**`options => options with { ... }` for conversation IDs (Anthropic C# SDK)**

`options => options with { ... }` is the lambda passed to `client.WithOptions` to set a conversation ID in Anthropic C# SDK traces. The C# `with` expression assigns `OpenTelemetryRequest`, whose `ConversationId` holds a string such as `"conv_42"`. `WithOptions` returns a client, stored here as `conversation`, and the Claude API calls of that conversation are made through it.

```csharp
var conversation = client.WithOptions(options => options with
{
    OpenTelemetryRequest = new() { ConversationId = "conv_42" },
});
var message = await conversation.Messages.Create(parameters);
```